Claude Cowork, Anthropic's desktop agent, can be extended with plugins, skills and commands. In its April 29, 2026 article on deploying the product across the enterprise, Anthropic says these three additions make Claude "even more capable and customizable to your work environment."